**Killing one session's sandbox on Docker Compose or on your own workers**

To end a single session's sandbox on self-hosted Claude Managed Agents, you have to find what runs that session's tools. If you run your own workers, that is a container or VM, and you stop it directly. On Docker Compose, the lookup is by label, starting from the session ID:

```bash
docker kill $(docker ps -q --filter label=cma-server.session=<session_id>)
```

The inner command lists the containers whose `cma-server.session` label equals the session ID, and `docker kill` stops them. The session's agent should already be paused when you run it.